Samuel's dashboard for switching Plugin builds at a telecom company logs only "400" or "409" when something fails, and the support team cannot tell one cause from another.

The Update Plugin endpoint of the Claude Plugins API (`POST /v1/organizations/plugins/{plugin_id}`, Claude Enterprise organizations only, not those with HIPAA readiness enabled) gives the specific reason in `error.details.error_code` of the response body. The codes are:

- `cmek_key_disabled` (400)
- `cmek_key_network_blocked` (400)
- `scan_failed` (400): the version did not pass its content scan, so it cannot be served
- `sandbox_egress_restricted` (403)
- `scan_pending` (409): the scan is still running, so retry once it finishes
- `skill_name_taken` (409)

Logging that field next to the status separates the cases. The endpoint can also return the general HTTP errors, so Samuel's handler needs a fallback for failures outside this list.